**Streaming mode for code execution requests**

Streaming on the Claude API is switched on with `"stream": true`. If the request also carries the code execution tool, which lets Claude run Bash commands and handle files in Anthropic's sandboxed container, the tool's events reach the client as they occur. The stream pauses while a command is actually running, and the result follows once it finishes.

```json
{
  "model": "claude-opus-5-6",
  "max_tokens": 4096,
  "stream": true,
  "messages": [{"role": "user", "content": "Compute the first 20 primes with a script"}],
  "tools": [{"type": "code_execution_20250825", "name": "code_execution"}]
}
```